**Should I treat `old_str` as a regex?**

*Coming from sed. I assumed the `old_str` value in Claude's text editor tool is a pattern, and that I should substitute every hit.*

Neither assumption holds. The `str_replace` command of `str_replace_based_edit_tool` requires an exact match for the text to be replaced. In an input such as this one, the parentheses and plus sign are literal characters to find in the file:

```json
{
  "command": "str_replace",
  "path": "primes.py",
  "old_str": "    for num in range(2, limit + 1)",
  "new_str": "    for num in range(2, limit + 1):"
}
```

Your application should make sure the old text occurs exactly once before replacing it. In any other case, zero occurrences or several, it sends an appropriate error message back to Claude in a `tool_result` with `"is_error": true`.